**When a row starts with a colored state word**

A row in Claude Code's list of background sessions that reads `Needs input · double jump or wall climb?`, with the leading state in color, tells you how the list is arranged: agent view is grouped by directory. If the same row shows just `double jump or wall climb?` beneath a header such as `Needs input`, the header is supplying the state, and you are looking at the default state grouping. Agent view opens with `claude agents` and is a research preview.